Blocking Claude.ai sign-in in Claude Desktop version 4.16336.0 or later takes two things in the configuration: a named third-party connection, and `deploymentMode` set to `3p`. With both, the app stays on that connection. If the connection is missing, the app opens Claude.ai sign-in in spite of the setting. A typo in the value leads to the same behavior, because any misspelled `deploymentMode` value counts as `3p`.